The rollout checklist for an architecture firm's drawing-review agent has a step that reads "start the ready-made worker from the terminal on our server." The step names `ant beta:worker`. The firm buys Claude through Google Cloud Marketplace.

That purchase route is Claude Models on Google Cloud (Anthropic managed), the Claude API that Anthropic operates and a Google Cloud project fronts. The `ant` CLI can be used with it (latest release, 1.43.0 or later), but `ant beta:worker` is not supported on this platform, so the step cannot stay.

The agent is still possible. Managed Agents works here through the platform's beta SDK clients, such as Python's `AnthropicGoogleCloud()` with `client.beta.sessions.*`. A self-hosted worker on this platform is one that the team writes itself; the usual steps for environment keys and the pre-built workers don't apply. The checklist needs a task for building that worker.